During a code review, a teammate asks why a new Ruby upload to Claude carries no beta header when an older service in the same repository sends one. The answer is that the Claude Files API has left beta. With the Anthropic Ruby SDK at version 1.64.0 or newer, file operations need no beta header and are called through `client.files`. The header in the older service is `files-api-2025-04-14`, and that service can be moved off it once its SDK is at 1.64.0 or above.